A design choice that looks wrong to an outsider reviewing a Claude API eval may have a good reason behind it, and the eval's author nearly always holds background that the reviewer lacks. A reviewer therefore describes what was noticed and proposes possible changes, instead of ruling the choice a mistake. This approach governs the reporting stage of an eval health audit, where findings are communicated in the form of observations and suggestions.